**Sessions endpoints (Claude API beta)**

The Sessions endpoints of the Claude API beta cover six operations on the session object itself: create, list, get, update, delete and archive. Creating and listing use the collection path `/v1/sessions`, and the other four address one session through its `{session_id}`.

```
POST   /v1/sessions                        Create Session
GET    /v1/sessions                        List Sessions
GET    /v1/sessions/{session_id}           Get Session
POST   /v1/sessions/{session_id}           Update Session
DELETE /v1/sessions/{session_id}           Delete Session
POST   /v1/sessions/{session_id}/archive   Archive Session
```